A beekeeping advisor keeps each customer's chat in its own database table and pastes the whole log into every new request, so that the agent remembers which hive swarmed last month. Claude Managed Agents (beta) has a resource for this, called a session. A session is one instance of an agent running inside an environment, and it maintains conversation history across multiple interactions. The session does not define the agent or the environment. Both are created separately, ahead of time, and the session references them by ID. In the Python SDK, with `agent` and `environment` already created:

```python
session = client.beta.sessions.create(
    agent=agent.id,
    environment_id=environment.id,
)
```

The advisor then sends the beekeeper's questions to that session as user events, and earlier exchanges stay in its history. On Amazon Bedrock, most session samples like this one need changes.